**Auditing a live agent for invalid thinking**

An agent on Claude Opus 5.5 may be rebuilding its tool list mid-conversation, and its owners want evidence before touching the code. On this model, thinking that fails the prefix check can reach Claude with no error, so status codes won't show it. The audit has three parts: add the Claude API beta header `thinking-binding-controls-2026-08-01`, keep `prefix_mismatch_behavior` unset, and record one field from each response. Model input stays exactly as it was. The field to record is the `input_transformations` array.